**Camera and microphone access for interactive connector apps on mobile**

Camera and microphone access for an interactive connector's app differs between Claude's two mobile apps. An interactive connector displays an app from a connected service inside a Claude conversation. In Claude for iOS, that app can use the camera and microphone only after you allow it. In Claude for Android, the app can't use them. These rules are among the limits that Claude places on any connector's app.